A small nonprofit plans its annual fundraiser almost entirely through Slack chat. The volunteer organizer would like automatic summaries but assumes she must buy and hook up a ticketing tool first.

She doesn't have to. For project tracking with Claude Tag, an issue-tracking connection is optional. Without one, Claude builds its digests from the channel history only, which suits a team whose updates live in messages.

If the group later moves its tasks into Linear, Jira, or Asana, connecting that tracker adds tracker state to the digests alongside what people wrote in the channel. She can ask `@Claude what can you access from this channel?` to see whether a tracker is connected, and an admin can add one that is missing.